**Q: We're going from chat-only HIPAA to the unified configuration on Claude Enterprise. We accepted GitHub's terms, so our integrations survive, right?**

Not GitHub. The built-in GitHub integration turns off even if an Owner accepted its terms. An Owner restores it and the other affected items in Organization settings:

- **GitHub integration:** turn it back on under Connectors.
- **Connectors with unaccepted terms:** these turn off, and their tool permissions change to Blocked. Under Connectors, accept the terms one connector at a time, then set tool permissions again.
- **Desktop extensions with unaccepted terms:** these are removed from the allowlist. Add each again under Connectors > Desktop extension allowlist.
- **Network egress:** this turns off unless an Owner accepted its terms, and your domain list is kept. Restore it under Capabilities > Code execution.